**Which validation step rejected the token?**

The `401` response to a failed Workload Identity Federation exchange won't answer that question, but Claude Platform records the answer. Recent attempts are listed with the failing step, alongside the claims read from the JWT and the issuer and rule used in the evaluation. Reading that record at the outset usually saves you from decoding and comparing the token by hand. It is the authentication history page in the Claude Console: https://platform.claude.com/keys/workload-identity?tab=history.